Five fields are required on every matter in the litigation log: `risk`, `materiality`, `status`, `opened` and `conflicts.status`. A null in any of them produces a missing fields flag. Matters rated high or critical face a further check for outside counsel, and when `outside_counsel.firm == null` they are reported as high-risk uncovered. The two checks come from the anomaly rules of `/portfolio-status`, the rollup skill in the litigation-legal plugin of Anthropic's claude-for-legal repository.